The manager of an amateur football league needs a small app where players log in, scores are saved, results update live and reminders go out before matches. Running a server is the part he dreads, because nobody in the league knows how to do it.

According to its listing in the Claude marketplace, the Tiniest Cloud plugin covers each item on his list. The listing says that every app, website, dashboard or report put online with it comes with six things built in: sign-in, a database, realtime, push notifications, scheduled jobs and AI. It also says there is no server to set up. For the league, sign-in matches player logins, the database matches saved scores, realtime matches live results, and push notifications and scheduled jobs match the reminders. He adds the plugin with the listing's "Add to Claude" button.